To let people create an account or log in using their Claude account, the developer of a plugin, app, or website needs to do two things, according to Anthropic's December 16, 2026 changelog entry on the beta of signing in with Claude. One is following the steps laid out in the docs. The other, which comes first, is creating an app in the Claude Console.